**Lookup guide: which Rust call fits which file situation**

Developers who use the Files API through Anthropic's Rust SDK meet a few recurring situations. Each entry gives the situation and the call that answers it.

**The file to send is stored on disk.** Build the `Upload`, the value that describes an outgoing file, with `Upload::from_path("report.pdf")`.

**The data exists only in memory.** Use `Upload::from_bytes(bytes, "report.pdf")`, passing the bytes along with a file name. Whichever constructor you picked, the media type is added with the same `.content_type(...)` call.

**A message should point at an uploaded PDF or other document.** Create the content block with `DocumentBlockParam::from_file_id`, which takes the ID of the uploaded file.

**A message should point at an uploaded image.** The constructor keeps its name and the type changes: `ImageBlockParam::from_file_id`.

**Claude created a file and you want a local copy.** Fetch it by ID and write it out:

```rust
client.files().download(file_id).await?.save_to(path).await?
```

This call carries a warning. Anything already present at `path` is overwritten, so supply a destination that your application has chosen. Do not fall back on the name that the file itself carries.

Two independent questions sit behind the first four entries. Where the data currently lives selects the `Upload` constructor, and what kind of file it is selects the block type. An image held in memory therefore pairs `Upload::from_bytes` with `ImageBlockParam::from_file_id`, and a PDF on disk pairs `Upload::from_path` with `DocumentBlockParam::from_file_id`.